**`ordinalName` mode for OpenSciEd lessons**

`ordinalName` is the most precise lookup mode of the Learning Commons Knowledge Graph tool `find_curriculum_lessons`, and the `k12-lesson-differentiation` skill in anthropics/k12-teacher-skills tells Claude to prefer it when available. It applies when an OpenSciEd lesson's curriculum position is known, either because the teacher named it by position or because the unit and lesson number are visible in the uploaded or fetched lesson.

```
find_curriculum_lessons(author="OpenSciEd", ordinalName="Science Grade 5, Unit 2, Lesson 3")
```

Abbreviations are expanded first, so G5 U2 L3 becomes Science Grade 5, Unit 2, Lesson 3.